An operations manager at a property-management software firm needs to point Anthropic's safeguards program at the firm's own cloud storage. She would rather use a web interface than write API calls, and she has no rights in the firm's cloud account.

The Claude Console supports this step of preparing to offer Enterprise Frontier Safeguards (EFS) on Claude Platform. As an Organization Admin of the organization that carries customer traffic, she:

1. Opens the Data retention page at https://platform.claude.com/data-controls/retention.
2. Selects **Organization** at the top.
3. Follows **Connect storage** under **Storage destinations**.

She does this together with the cloud team, because part of setting up customer-owned storage takes place in the cloud account. If the firm uses a customer-managed key, it creates and registers that key too.